A planning form is useful for solution design when it captures how a process runs today, where it stalls, what goes in and comes out, what a good result would be, and which limits apply. A nonprofit using Claude.ai names those topics when requesting the form as an artifact. The request also calls for distinct sections, blanks to fill in, an output file to return to Claude, and instructions at the end on using it. This request is the first prompt in Claude Academy's workflow improvement planner.